A language-tutoring service keeps learner progress notes through an agent running in Docker. The developer already stops containers with SIGTERM, yet the latest notes sometimes vanish, and containers die about 10 seconds after the signal.

That timing is Docker's default: it sends SIGKILL 10 seconds after the stop signal. A self-hosted worker for Claude Managed Agents (beta), the process that runs sessions on your host, needs time to end an in-flight tool call and upload changed files to a memory store, where the agent's notes are kept.

Keep using SIGTERM and raise the limit. Pass `--stop-timeout 60` to `docker run`, or `--stop-timeout 210` for a Python SDK worker. Under an orchestrator, set the termination grace period to the same number of seconds: 60, or 210 for Python.